# How to Retrieve an API Key's Details with curl

These steps fetch the record for one API key through the Retrieve API Key endpoint of Anthropic's Admin API.

**1. Have an Admin API key ready.** The endpoint requires one. In the command below, the `ANTHROPIC_API_KEY` environment variable supplies the Bearer token, so the value stored there must be your Admin API key.

**2. Put the target key's ID in `API_KEY_ID`.** This value fills `api_key_id`, the endpoint's single path parameter, which is a string. An example ID is `apikey_01BcDeFgHjKmNpQrStUvWxYz`.

**3. Send the request.**

```bash
curl https://api.anthropic.com/v1/organizations/api_keys/$API_KEY_ID \
    -H 'anthropic-version: 2026-10-21' \
    -H "Authorization: Bearer $ANTHROPIC_API_KEY"
```

The `anthropic-version` header is an optional string for this endpoint. The command above sets it to `2026-10-21`.

**4. Read the result.** The endpoint returns an `APIKey` object. The example 200 response has eleven fields: `id`, `created_at`, `created_by`, `expires_at`, `key_type`, `name`, `partial_key_hint`, `principal`, `scope`, `status` and `type`.

**5. Check the simple values first.** In the example, `type` is `"api_key"` and `id` begins with the prefix `apikey_`. The key's `name` is `"Developer Key"`, its `key_type` is `"user"`, and its `status` is `"active"`. Note that `type` and `key_type` are separate fields with different values, so a script that reads one should not mistake it for the other.